**Adding an instruction when Claude Code starts**

Sometimes the need is an extra instruction handed to Claude at the moment Claude Code starts, with all existing instructions left intact. An output style, the feature that sets Claude's role, tone, and response format for a session, isn't the best match for that. Claude Code has a startup flag that puts the addition at the end of the system prompt and takes nothing away: `--append-system-prompt`.